**It worked on the test page with an Enterprise account, so why not elsewhere?**

An Enterprise account can get the sign-up offer on your connector's claude.ai test page, yet people in Claude Enterprise organizations don't get it otherwise. Other account situations suppress it too. A person installing the connector for a whole Team organization sees nothing, although members are offered it when they first connect. Admin-managed sign-in to the connector hides it. So does already having the connector with sign-in completed, until the person removes the connector and adds it again. The offer in question is the **Continue with Claude** dialog box, part of the beta for signing in with Claude.